"Something went wrong" is the only message that a brewery's internal setup wizard shows when its test call for Claude security results fails. The developer wants each failure to suggest a fix.

The Security posture endpoint of the Claude Compliance API, `GET /v1/compliance/organizations/{organization_id}/security_posture`, ties these request mistakes to status codes:

- **400:** the required `anthropic-version` header is missing.
- **400:** the URL carries a query parameter. The endpoint accepts none, so an appended `?limit=10` fails the request.
- **404:** `organization_id` is not the `uuid` of a linked organization from List organizations.

For a 400, the wizard can advise adding the version header, such as `anthropic-version: 2026-10-21`, and removing everything from the `?` onward. For a 404, it can ask the user to pick the `uuid` from List organizations again, because any other value in that path position returns 404.